**Briefing: commits, versions and pull request scope in Anthropic's C# SDK**

Release automation writes the package versions and the per-package changelogs in the anthropic-sdk-csharp repository, which holds Anthropic's official C# SDK. According to the repository's CLAUDE.md guide, commit messages are what drive that process.

**Commit format.** The project uses Conventional Commits, a format in which each message starts with a type and often a scope. Examples include `feat(scope):`, `fix(scope):`, `chore`, `docs` and `refactor`. Both release-please, the release tool, and the changelog are driven by these messages.

**Breaking-change markers.** Either a `!` or a `BREAKING CHANGE:` footer in a commit affects the version that release-please cuts:

- For the `Anthropic` package, the marker produces a major version.
- For the platform packages that are still pre-1.0, it produces a minor version.

Major bumps happen rarely, and the decision belongs to the maintainers. A small change that is breaking only in a technical sense does not warrant one. For such a change, the contributor explains the compatibility impact in the pull request instead.

**Scope of a pull request.** Each pull request carries one logical change and is made against the current default branch, which is `main` on the public repository. Churn that only touches formatting goes in a commit of its own, and line-ending fixes count as formatting. Large pull requests that mix several concerns tend to be sent back so that the author can split them.